**Cost is secondary for us. Which Claude setup did best at finding bugs across a codebase too large for one context window?**

Claude Fable 5.2 working alone scored highest on Anthropic's internal defect-search benchmark, which ran on Claude Managed Agents over about 22 million tokens of Python with 130 planted defects. "Alone" means one session per part, each given the findings so far, with no subagents. These runs took place before the model's release.

At `low` effort, Fable 5.2 reached a mean F1 of 0.866 for $357 per run. At `medium` it reached 0.877 for $378, and at `high` 0.909 for $563. Every one of those levels beat Claude Opus 5.5 alone at `medium` (0.827) and at `high` (0.850), for 1.5 to 2.8 times the cost.